A developer who wants every participant in a Zoom meeting to see the same live app state can find a worked example guide on Collaborate mode inside the `zoom-apps-sdk` skill. That skill belongs to a Claude plugin whose purpose is to help plan, build and debug Zoom integrations. The plugin is the Zoom plugin, kept under `partner-built/zoom-plugin` in the GitHub repository anthropics/knowledge-work-plugins.